**Q: When `tres-rollup-rules` validates its suggestions, does it spin up a reviewer agent and pass it the candidate rules?**

It doesn't. Step 2.5 of the `tres-rollup-rules` skill, part of the TRES Finance plugin for Claude Code, is a mandatory quality gate for proposed rollup rules. In it Claude invokes the `tres-rollup-review` skill once, via the Skill tool. That call loads the review checks into Claude's own context. It is not a separate agent and it takes no arguments, because the candidate rule objects from the discovery step are already in context and nothing has to be passed. Claude then follows the loaded instructions itself. The skill says not to skip this gate.